During a cleanup of a podcast show-notes generator, a reviewer flags one line as possibly redundant. The author hesitates to delete it, fearing different answers or cache misses on the long transcript prompts. The service calls Claude Sonnet 5.6 through the Claude Messages API, and the line is:

```json
"thinking": {"type": "adaptive"}
```

Removing it is safe. It requests adaptive thinking, in which Claude determines whether and how much to think, and Claude Sonnet 5.6 already does that when no `thinking` field is sent. On any model that thinks by default, the explicit value and the missing field are equivalent, for behavior and for caching alike.

The equivalence depends on the model's default. Claude Opus 4.8, Opus 4.7, Opus 4.6, and Sonnet 4.6 have thinking off without the field, so on those models deleting the line would turn thinking off.